A junior developer at a catering company is writing a script to correct a stored note about menu preferences. He has two identifiers copied into a scratch file, one beginning `memstore_` and one beginning `mem_`, and he can't remember which goes where in the URL.

The beta Update a Memory endpoint on Amazon Bedrock needs both, as path parameters. `memory_store_id` is the ID of the memory store that holds the memory, and it looks like `memstore_...`. `memory_id` is the ID of the memory being updated, and it looks like `mem_...`. A memory is one text document inside the store, so the container's ID comes first and the document's ID comes last:

```
POST /anthropic/v1/memory_stores/{memory_store_id}/memories/{memory_id}
```

The prefixes tell him which value is which: the `memstore_` value follows `/memory_stores/`, and the `mem_` value follows `/memories/`.